Twinkle Hub, the open data service listed in the Claude marketplace, covers Taiwan's parliamentary record through bills, interpellations, floor votes and attendance. It also offers full-text search of the gazette. That search goes down to the level of a single motion and includes the motion's proposers and co-signers.